**Q: Can a Claude Code mod put some kind of wallpaper behind the chat? And would it show in my terminal?**

A mod can do it in the Desktop app's Code tab, where it's called a backdrop. The terminal doesn't draw backdrops. Call `$.theme.set` with a `backdrop`, then draw it in a `ui.render` hook at the `Backdrop` render site. A render site is a place where a mod can draw. To take the backdrop off, call `$.theme.clear()`.

```javascript
await $.theme.set({ backdrop: { scene: 'night-sky' }, overrideColorScheme: 'dark' })
```

`$.theme.set` and `$.theme.clear` require Claude Code v2.1.319 or later, and the `scene` form above requires v2.1.323 or later. Since `$.theme.clear()` removes the session's theme whichever mod set it, call it only when the user asks.